**Our custom tool dumps a whole log into its result. On self-hosted Claude Managed Agents, the agent seems to miss part of it, and one session died after we returned a huge document. I assumed we'd see an error if something was too long?**

For text, you won't. A self-hosted Claude Managed Agents server cuts long text in a custom tool result and gives no warning, which explains the missing part of the log. Have the tool return only what the agent needs, such as the lines relevant to the failure being investigated.

The ended session matches a separate behavior: large documents and search results can end a session. Keep each of them small enough to fit within the model's context window.